Ten seconds of running time and 64 KiB of output are the ceilings for a status line program in Claude Desktop on 3P; exceeding one of them causes Claude to stop the program. Of what it prints, only the first line that is not empty reaches the user, and at most 200 characters of it. Color is available through ANSI codes in the ranges 31 to 36 and 91 to 96. These rules govern the program set in `sessionStatusLine`, available since version 4.4212.0.